In a catch-up loop over the Compliance API Activity Feed, the `has_more` field tells the client whether it has reached the present. Every page returned sits adjacent to the cursor passed in `before_id`, so the loop moves toward the newest activity one page at a time. While `has_more` is `true`, newer pages remain between the response's `first_id` and now. Those pages stay unread until the loop completes or a later run fetches them. Write the cursor to storage only after a response reports `has_more` as `false`.